No reply has arrived after Claude described how it plans to grade a Claude app's outputs, and the plan looks sound to Claude. Building still may not start, because neither a quiet user nor the assistant's confidence amounts to a clear yes. The same holds for the proposed inputs. In the `claude-api` skill's `/claude-api build-eval` workflow, these two sign-offs alone wait for prose, while other decisions are made with a click.